**How do I give a plugin to just one team first?**

*We'd love to trial an organization-owned plugin with a small pilot group before the whole company gets it. We're on Claude Enterprise and use the Plugins API.*

Use a group-level installation setting, which controls who can use the plugin. It takes two calls:

1. Find the pilot group's ID with `GET /v1/organizations/rbac_groups`. The ID starts with `rbac_group_`.
2. Send `POST /v1/organizations/plugins/{plugin_id}/installation_settings/{target}` with that group ID as `{target}`, giving the group its own setting, for example `auto_install`.

Leave the organization-wide value at `not_available` during the pilot. As long as it stays there, the group's members are the only people who get the plugin.